# Glossary: profile and credential terms in the `ant` CLI

These entries define terms that come up when authenticating `ant`, the Claude Platform command-line tool.

**Profile.** The name under which `ant` stores a sign-in. Typing `ant profile list`, with nothing after it, displays the profiles.

**Active profile.** The profile that a command uses when it names none. It is `default` until another profile is made active.

**Profile config.** The file `configs/<profile>.json`, created by a profile's first sign-in. The profile configuration file has a federation block.

**Credentials.** What `ant auth login` writes to `credentials/<profile>.json`. A token from an interactive sign-in is scoped to one workspace at most.

**Writable key.** A setting that `ant profile set` can change. Two of them are IDs, `workspace_id` and `organization_id`. The other four are `console_url`, `client_id`, `scope` and `base_url`.

**Rebinding.** Moving an issued token to a different workspace, which `ant profile set workspace_id` doesn't do. The command notes the target workspace in the profile config, and the existing token keeps its original scope. Signing in again under that profile with `ant auth login` mints a token for the new workspace.

**Interactive sign-in.** The browser-based OAuth flow against the Claude Console that `ant auth login` opens. It is meant for local development and scripting on your own machine.

**Workload Identity Federation (WIF).** Authentication for workloads that run non-interactively. CI, servers and containers use WIF in place of an interactive sign-in.